# What the List Code Artifacts endpoint covers

An Artifact is a page, site, document or similar item that belongs to an organization using Claude. The Claude Compliance API lists these items through List Code Artifacts, `GET /v1/compliance/apps/code/artifacts`. A call returns Artifacts owned by the organizations that sit under the parent organization, ordered by Artifact identifier.

Despite the word "code" in the path, the results are not limited to Claude Code output. Each record carries an `artifact_type`. The value `code` marks any page or site that was not made from an Artifact type, whether it came from Claude Code, chat, Cowork or another Claude product. Every other value names the built-in type that the Artifact was made from:

| `artifact_type` | Made from |
|---|---|
| `claude_docs` | Claude Docs |
| `claude_slides` | Slides |
| `claude_design` | Design |
| `claude_design_systems` | a design system |
| `claude_motion` | Motion |
| `claude_dashboards` | Dashboards |
| `claude_sheets` | Claude Sheets |
| `other` | a built-in type that this list does not name yet |

Three groups of Artifacts never appear in the results: those that were permanently deleted, those that data retention removed, and those whose owning child organization has since been deleted.

A fourth exclusion comes from a naming overlap. A chat message has an `artifacts` field, and the items listed there are a separate resource. List Code Artifacts does not return them. Their content is downloaded with `GET /v1/compliance/apps/artifacts/{artifact_version_id}/content`, a path that has no `code` segment and takes a version identifier.